Five common slide types appear in the guidance for populating investment banking pitch decks: Market Definition, Market Sizing/TAM, Competitive Landscape, Financial Summary and Transaction Comparables. To learn what data each one needs, how to format it and what column headers might look like, the pitch-deck skill in the Pitch Agent plugin of Anthropic's anthropics/financial-services repository points Claude to its reference file `reference/slide-templates.md`.